**Testing from a chat before deploying anywhere**

Yuki is a student building a flashcard tool over a weekend. The code changes every few minutes, and she doesn't want to set up hosting yet, but she does want to see Claude call her tool from a claude.ai chat. Her server runs at `http://localhost:3000/mcp`, and claude.ai can't reach that address, since Claude connects to URL-added connectors from Anthropic's infrastructure over the internet.

A tunnel solves this. An MCP server, the program that offers tools to Claude, can stay on her own machine and be exposed through a tunnel. She can then test it in Claude as a custom connector, a server added by URL to her account, and check the connection, the tool list, and a real call from a chat. If her server has no sign-in, like the quickstart dice server, anyone who can reach it can call its tools.